**`claude gateway --config gateway.yaml`**

The `claude gateway` command runs the Claude apps gateway server, the self-hosted service that sits between Claude Code clients and a model provider. It takes a YAML configuration file through `--config`:

```bash
claude gateway --config gateway.yaml
```

Claude apps gateway is included in the `claude` binary, which is the same executable developers use to run Claude Code on their laptops. Both the gateway server machine and each developer's machine need Claude Code v2.1.195 or later.